**Giving up on threading for one oversized conversation**

Replaying normally repairs a Claude API message thread (beta): the full conversation goes out in a new create request and later turns continue from it. If the very next continue request gets a 404 anyway, storage may be the obstacle, as with a very large conversation. Send the request with no `thread` field. SDK thread helper users otherwise see a replay each turn; to switch to unthreaded requests, create the helper with `unsupported_request_behavior` set to `continue_unthreaded`, as Python spells it.